**Q: My `tool_search` handler sometimes returns the wrong tools to Claude. What can I change in the retrieval?**

The Claude Cookbook recipe "Tool search with embeddings" (November 24, 2025) suggests two ways to improve search quality. The first is to experiment with different embedding models, for example larger ones like `all-mpnet-base-v2`. The second is to implement hybrid search, which combines semantic matching with keyword matching (BM25).

Both changes happen in your own code, because the recipe's search is client-side: Claude sends a natural language query to the `tool_search` tool, and your Python application finds and returns the matching tools. The recipe uses the `sentence-transformers` package and its `SentenceTransformer` class. It lists both ideas as next steps beyond its demo.